An inventory agent that calls tools over several turns benefits from reasoning between those calls and carrying that reasoning forward. Claude supports this on one condition: the application returns the thinking blocks from each response unchanged, even the empty ones, and includes them whenever it sends tool results. Forcing a tool call conflicts with this, as it skips thinking or produces an error. The Messages API setting to combine with tools is adaptive thinking, written in the Python SDK as:

```python
thinking={"type": "adaptive"}
```